`BetaToolResultBlockParam.Content.Block.ofText(...)` wraps a text block so that a Java `BetaRunnableTool` can return it in a list, which is how a result gets marked for prompt caching under the Claude SDK's beta tool runner. The list goes to `ofBlocks()`, used in place of `ofString()`.

```java
BetaRunnableTool searchDocuments = BetaRunnableTool.of(SearchDocuments.class, input -> {
    String largeResult = "..."; // a long document worth caching
    return BetaToolResultBlockParam.Content.ofBlocks(List.of(
        BetaToolResultBlockParam.Content.Block.ofText(
            BetaTextBlockParam.builder()
                .text(largeResult)
                .cacheControl(BetaCacheControlEphemeral.builder().build())
                .build())));
});
```

The marker sits on the inner `BetaTextBlockParam` because the Java runner does not currently support `cache_control` on the outer `tool_result` block.